**I want a finished session closed to further input but still available for debugging. Which operation fits?**

**Answer:** Archive it. In Claude Managed Agents (beta), an archived session accepts no new events, and its history is kept, so you can look back at what happened.

Deleting goes much further. It is permanent, and it removes three things: the session record, its events, and its sandbox. Reserve deletion for the point when nobody needs the history anymore, for example after the bug you were chasing is fixed.

Both operations share a precondition: a running session can be neither archived nor deleted. If the session is still active, send `user.interrupt` and wait for `idle` first.